Most of a translation bureau's Ruby tooling talks to Claude with whatever credentials the machine provides. One nightly task differs: it has to run under one particular key that a settings object supplies. The developer needs to force that key for this task without changing how the rest of the code works on her laptop.

The `api_key:` keyword of `Anthropic::Client.new` in the Anthropic Ruby SDK exists for this case, where a specific key must be injected. Everywhere else, and for local development in particular, the argument-free constructor is preferred over hardcoding a key. It resolves `ANTHROPIC_API_KEY`, `ANTHROPIC_AUTH_TOKEN` or an `ant auth login` profile from the environment.

```ruby
# Everyday use, including Managed Agents code in local development
client = Anthropic::Client.new

# Only when one specific key must be injected
client = Anthropic::Client.new(api_key: "your-api-key")
```